# How to move a `between_tools` request from Claude Sonnet 5.5 to Claude Opus 5.6

Claude Sonnet 5.5 accepts a thinking type called `between_tools`, which switches off up-front thinking. Claude Opus 5.6 (`claude-opus-5-6`) answers the same setting with a 400 error, so a Messages API request needs more than a new model ID.

The starting request body on Claude Sonnet 5.5:

```json
{
  "model": "claude-sonnet-5-5",
  "max_tokens": 4096,
  "thinking": { "type": "between_tools" },
  "messages": [{ "role": "user", "content": "..." }]
}
```

1. **Fix the thinking type.** Either delete the `thinking` field or set its type to `"adaptive"`. Adaptive thinking is on in both cases.
2. **Choose an effort level.** The `effort` value in `output_config` controls how much the model thinks. Pick a lower level where you want less thinking.
3. **Raise `max_tokens`.** Thinking tokens on Claude Opus 5.6 count toward this limit, so the request needs room for them. They are also billed as output tokens, including when the thinking text isn't returned.

The finished request on Claude Opus 5.6:

```json
{
  "model": "claude-opus-5-6",
  "max_tokens": 16000,
  "output_config": { "effort": "low" },
  "messages": [{ "role": "user", "content": "..." }]
}
```

4. **Check your interface.** A progress update is text between tool calls that runs longer than a sentence or two. With `between_tools`, Claude Sonnet 5.5 returns a summary in each one. Claude Opus 5.6 leaves `thinking` blocks empty by default, so those updates can vanish from the screen without any error. To get a summary of each update while reasoning stays hidden, set the `display` field of an adaptive `thinking` object to `"updates"`. That value is in beta and needs the `thinking-display-updates-2026-08-18` beta header.